**Last I remember, Compliance API file activities told you the document's name. Has that gone away?**

Activity Feed entries about a file, project document, or artifact do not include its name or title. As of September 24, 2026, `filename` and `title` on these activities are always `null`, an empty string, or omitted, including on activities recorded before that date.

To get the name, take the activity's `claude_file_*`, `claude_proj_doc_*`, or `claude_artifact_version_*` ID and pass it to the matching Compliance API metadata endpoint. That call needs a Compliance Access Key with the `read:compliance_user_data` scope. The lookup is impossible in two cases: the file, document, or artifact has been deleted, or the activity carries no such ID.